The anthropics/anthropic-sdk-csharp repository on GitHub holds the official C#/.NET SDK for the Claude API. Its contributor guide, CLAUDE.md, describes the code as having two origins. Much of it is generated from the OpenAPI spec, the machine-readable description of the API. On top of that generated base sit hand-written parts: helpers, adapters, credentials and platform clients. The library is installed from NuGet as the `Anthropic` package:

```bash
dotnet add package Anthropic
```